The input source list in `/claude-api build-eval` ranks where realistic eval inputs for a Claude application can come from. Production transcripts or logs are first. Bug reports, support tickets and "this went wrong" examples are second. Third come examples hand-written by the app's developer, and fourth are inputs synthesized from the codebase. The workflow moves down the list and uses the first source that is available and that the developer is comfortable using. This applies whether or not an eval set already exists.